An entry in the response of `GET /v1/organizations/rate_limits`, the beta List Organization Rate Limits endpoint of the Claude API, stands for exactly one rate-limit group. Groups come in two kinds. One kind is a model family. The other is an API-surface category, such as the Message Batches API or the web search tool. Alongside the group it describes, the entry holds the set of limiter values that apply to that group.